**Late result after a paused response**

A late result delivers more about an async tool call that was first answered with `status: "running"` on the Claude Messages API. When the latest response has `stop_reason` `pause_turn` and an unfinished server tool or MCP connector call, the late result should be kept back and sent after the next response that isn't paused. The API does accept it with the paused response. The risk lies with the model: a Claude model that supports async tools, such as `claude-opus-5-6`, might take the result for text in the other tool's output, tell the user, and wait.